**If someone wanted to propose bringing archive downloads back for MCP skills, what would they have to solve first?**

SEP-2640, the Model Context Protocol (MCP) Skills Extension created on 2026-04-23, names two questions to settle first.

One is how to bound host-side unpacking risk. The SEP suggests, as a possibility, restricting the format to a profile that admits no symlinks and no non-regular entries and has a declared uncompressed size. The other is how to keep an archive strictly an optimization and never the sole way to retrieve a skill, so that any conforming host can still read any conforming skill.

There is also a firm requirement: an archive would have to unpack to exactly the file set enumerated in the skill entry's `resources`. Archives remain outside the extension as accepted.